**Worked example: a leaking remote video handler in ZoomVideoSDK.Wrapper**

ZoomVideoSDK.Wrapper is the C++/CLI layer through which C# apps reach the native Zoom Video SDK on Windows. The Zoom plugin's "UI Integration Guide for Zoom Video SDK Windows", kept in Anthropic's knowledge-work-plugins repository, reviews it for production use.

*What the review already approves.* The wrapper uses `gcroot<T^>` to prevent garbage collection, pairs a finalizer with a destructor, and converts YUV frames with `LockBits`, which the guide calls 100x faster than `SetPixel`. `SimpleNativeHandler` implements all 80+ delegate callbacks, every operation reports a status message, and `StopVideoPreview` cleans up its handler.

*The problem.* Remote video is handled less carefully. Two medium-severity findings concern it: the `RemoteVideoHandler` at line 947 leaks memory, and line 987 calls `unSubscribe(nullptr)` where it should pass the delegate actually used for the subscription.

*The fix.* One patch covers both by remembering each handler under its user ID:

```cpp
// ZoomSDKManager.h - Add member to track handlers
private:
    std::map<String^, RemoteVideoHandler*> m_remoteHandlers;

// In SubscribeToUserVideo
RemoteVideoHandler* remoteHandler = new RemoteVideoHandler(this, userId);
m_remoteHandlers[userId] = remoteHandler;  // Store for later cleanup

// In UnsubscribeFromUserVideo
if (m_remoteHandlers.ContainsKey(userId)) {
    RemoteVideoHandler* handler = m_remoteHandlers[userId];
    videoPipe->unSubscribe(handler);  // Pass actual handler
    delete handler;
    m_remoteHandlers.Remove(userId);
}
```

Subscribing stores the new handler. Unsubscribing retrieves it, hands it to `unSubscribe`, deletes it and drops the entry.

*A related low-severity item.* The wrapper simplifies its stride calculation at lines 1162 and 1212. The review recommends reading the real values with `data->GetYStride()`, `GetUStride()` and `GetVStride()`.